"Do I have to agree to anything just to run this?" asks a podcast editor who downloaded FFmpeg 7.0.2 over a peer-to-peer network. He also thinks he may change the code later.

FFmpeg 7.0.2 is listed under the GNU General Public License v3.0 in THIRD_PARTY_NOTICES.md of the anthropics/skills repository. Section 9, "Acceptance Not Required for Having Copies," says he need not accept the License to receive or run a copy of the Program. Ancillary propagation that occurs solely as a consequence of using peer-to-peer transmission to receive a copy needs no acceptance either.

Changing the code is another matter. Nothing other than the License grants permission to propagate or modify a covered work, meaning a work the License governs, and those actions infringe copyright if he does not accept it. By modifying or propagating the work, he indicates his acceptance of the License to do so.